# Comparison: Section 6 and Section 7 of the Claude for Financial Advisors contributor agreement

Anthropic, PBC owns and manages the Claude for Financial Advisors project, a plugin of Claude Cowork workflows. Two neighboring parts of its Individual Contributor License Agreement v2.2 cover different material. Section 6 deals with Contributions, meaning original works of authorship that a contributor intentionally submits for inclusion in, or documentation of, products that Anthropic, PBC owns or manages. Section 7 deals with work that is not the contributor's original creation.

| | Section 6 | Section 7 |
| :-- | :-- | :-- |
| Title | Support and Warranties | Third-Party Work |
| Covers | The contributor's Contributions | Work that is not the contributor's original creation |
| Contributor's choice | Support may be free, paid, or not offered | The work may be submitted, separately from any Contribution |

**What Section 6 does not ask for.** Support is expected only as far as the contributor desires to give it. Unless applicable law requires it or it is agreed to in writing, Contributions carry no express or implied warranties or conditions of any kind and are supplied "AS IS". The disclaimer reaches title, non-infringement, merchantability, and fitness for a particular purpose, and it is not limited to those four.

**What Section 7 asks for.** A contributor who passes along someone else's work to Anthropic, PBC must give the complete details of its source. The same goes for any license or other restriction of which the contributor is personally aware, including but not limited to related patents, trademarks, and license agreements. The work must also bear a conspicuous marking that reads "Submitted on behalf of a third-party: [named here]".

The project's README states that it is a reference implementation and is not accepting contributions.